**Authenticating the GitHub MCP server in the Claude Cookbook demo**

Before a Python agent built on the Claude Agent SDK can use the GitHub MCP (Model Context Protocol) server in the Claude Cookbook demo, it needs a credential from GitHub. Access to public repos with no account permissions, the defaults of a "Fine-grained" Personal Access Token, is the simplest setup for the demo. The token goes into the `.env` file as `GITHUB_TOKEN="<token>"`. After `load_dotenv(override=True)`, the server definition passes it along:

```python
"env": {"GITHUB_PERSONAL_ACCESS_TOKEN": os.environ.get("GITHUB_TOKEN")},
```